The approval email from Anthropic arrived on Monday, and an engineer at a music streaming company told her team that their playlist-tagging pipeline was now covered. Nobody had touched a setting since the application went in, and nothing about their Claude setup had changed.

She had mistaken eligibility for activation. Approval of an application for Enterprise Frontier Safeguards (EFS), which is in beta, only makes a company eligible. EFS stays off until the company does two more things: it accepts the EFS terms, and it sets up a workspace. This holds on Claude Platform, on Claude Platform on AWS, and on Claude Models on Google Cloud (Anthropic managed). On Claude Platform, a company can't undo accepting the terms itself, so her team should first read what getting access changes for its linked organizations.